**Pausing until a render is done**

An architecture studio's assistant launches 3D renders. Its developer added a home-made "check status" tool and answers each check with "not yet", spending a request every time.

The wait tool, part of async tools on the Claude Messages API, fits here on models that support async tools. Declare it beside the render tool in Python:

```python
{"type": "wait_20261101", "name": "wait", "max_wait_seconds": 600}
```

The render call first receives a `tool_result` with `"status": "running"`. If a response then calls only `wait` while that call is running, the loop holds the wait call, meaning that it leaves the call unanswered. The hold lasts until a running call finishes or the time limit passes. At that point, the loop answers the wait call and sends any late results, the final results of finished renders, in the same `user` message.